Staff at a logistics firm keep asking their IT administrator for the AI browser helper they have read about. The firm is on Claude's Team plan, and the administrator wants to decide centrally whether it is on and which sites it can reach.

Anthropic expanded Claude in Chrome, its extension that lets Claude take actions in the browser, to all paid plans on December 18, 2025. That update added Pro, Team and Enterprise to the Max plan, and Anthropic said it followed months of real-world testing. On Team and Enterprise, admins have two controls. They can enable or disable the extension org-wide, and they can configure site allowlists and blocklists, meaning lists of permitted and barred sites. Anthropic also added an undated update to its announcement "Piloting Claude in Chrome," saying that Claude in Chrome is now generally available.